# Design note: how seat tier type shapes billing behavior in Claude for government

Claude for government has two kinds of seat tier, self-managed and Anthropic-managed. The kind an organization uses affects what its owners see in the organization admin portal and what happens when the billing account, the pool that funds self-managed usage, runs dry.

**Balance visibility.** Using self-managed tiers is necessary for the **Billing** page to display the available balance, but it is not sufficient. The organization must also either manage the account or be the only organization on it. Without both, the page gives the reason that no balance appears.

**Alerts.** Spend alerts fire at two stages: as the balance runs low, and again when it runs out and requests are refused. Each stage brings a banner on every page of the organization admin portal and an email to Owners and Primary Owners. An organization made up only of Anthropic-managed tiers gets no banner and no email.

**Alert content.** Where the organization can see the balance, the banner and the email both state the percentage of its credits that is left. Expired credits are not counted.

**Continuity.** An empty balance does not stop people on Anthropic-managed tiers. Someone whose requests are being refused can work again once moved to such a tier.

**Ending the alert.** The banner normally remains until Anthropic adds more credits. Since organizations with only Anthropic-managed tiers are not alerted, moving everyone to those tiers and deleting the self-managed tiers clears it as well.